**Building a Java MCP client by hand versus through Spring AI**

A Java developer who wants to construct synchronous or asynchronous Model Context Protocol (MCP) clients manually should turn to the MCP Java SDK Client documentation, found at https://java.sdk.modelcontextprotocol.io/. The Java quickstart chatbot takes a different route. As a demo, it leaves client creation to framework machinery and describes the clients in configuration. That machinery is Spring AI's MCP auto-configuration together with its boot starters.